GitHub CLI Health Check is a plugin in the Claude marketplace, listed at claude.com/marketplace/plugins/github-cli-health-check. Its listing describes it as a "dual-path daily GitHub CLI health check." The tool under examination is the GitHub CLI, the command-line program invoked as `gh`. "Daily" gives the schedule, and "dual-path" means that the check runs in two places: as a Claude Code cloud Routine and as a Cowork scheduled task.